**Q: Which `/claude-api` workflows can send me into eval building, and how does that end differently from running `/claude-api build-eval` directly?**

Four claude-api skill workflows can use eval building as a sub-step: `/claude-api hillclimb`, `/claude-api cost-optimize`, `/claude-api latency-optimize` and `/claude-api migrate`. A direct run of `/claude-api build-eval` ends by pointing you to whichever of those matches your reason for wanting the eval. As a sub-step it skips that pointer. The commit decision still gets completed: commit the eval (recommended), commit it with its transcripts, or don't commit. Work then goes back to the workflow that called it, so a latency project resumes in `/claude-api latency-optimize`.